**`session_name: sub` in the Claude apps gateway**

`session_name: sub`, placed in an upstream's `assume_role` block in `gateway.yaml`, names each developer's AWS session by user ID rather than by email. The value of `session_name` points to a claim in the developer's token. When the token lacks that claim, the Claude apps gateway doesn't send the developer's requests through this upstream, and the operator log advises switching to `sub` or setting `oidc.email_claim`.

```yaml
assume_role:
  role_arn: arn:aws:iam::123456789012:role/claude-gateway-bedrock-user
  session_name: sub
```